**Q: My reading of PKCE is that the verifier stays out of the Zoom authorize URL and only the hash goes there. Do I have that right?**

You do. The `code_verifier`, the app's random secret, must never be placed in the authorization URL. Of the PKCE values, the authorization request sends only `code_challenge` (the SHA256 hash of the verifier) and `code_challenge_method=S256`. The verifier itself is sent only in the later token exchange. The Zoom plugin's PKCE guide in Anthropic's knowledge-work-plugins repository counts exposing the verifier among its common mistakes and contrasts the two versions:

```javascript
// Wrong: verifier in the URL
authURL.searchParams.set('code_verifier', verifier);

// Correct: only the challenge and its method
authURL.searchParams.set('code_challenge', challenge);
authURL.searchParams.set('code_challenge_method', 'S256');
```